Microsoft Foundry lists one API for Claude vision, the feature that lets Claude take images as input. The Messages API has the status Available there for all Claude models, and the listing adds no restriction on image source type or size, unlike the base64-only condition on Amazon Bedrock. Claude Managed Agents has no vision entry on Microsoft Foundry, so a design that needs images in agent sessions should look at a platform that lists it, such as the Claude API.